After his company began circulating a list of what each person's Claude requests in Slack cost, Yusuf, a recruiter, stopped asking Claude for help in the hiring channel. He assumed that the amounts were now being charged to his own seat.

They are not. Per-user attribution in Claude Tag (Claude working in Slack) doesn't change billing. An administrator on a Claude Enterprise plan gets those figures by grouping the beta cost endpoint of the Usage and Cost Analytics API by `claude_tag_user_id`. Work in channels still bills to the organization's usage balance and to no user's seat, whatever name appears on the row.

One-to-one direct messages are a separate case: when a member has connected a Claude account, those DMs bill to the sender's own seat. Yusuf's requests in the hiring channel are channel work, so the organization's balance pays.